`redact` is the method that Memory Versions in Managed Agents (beta) offer in place of removal. A memory version has no `delete` and no `archive`. Its full method set in the Python and TypeScript SDKs is `list`, `retrieve`, and `redact` under `client.beta.memory_stores.memory_versions`. In Go the equivalents are `List`, `Get`, and `Redact` under `client.Beta.MemoryStores.MemoryVersions`.